`anthropic-managed-claude.cloudpartnerservices.goog` links a project's usage of Claude Models on Google Cloud (Anthropic managed) to your Google Cloud Marketplace subscription. Every project that calls the product has to enable it, alongside `claude.googleapis.com`. Sometimes `gcloud services enable` can't find this service. In that case, run the command again while using the account that completed the Marketplace purchase, or get in touch with your Anthropic account representative.